AWS SigV4 signing is how a request to List Sessions (`GET /v1/sessions`, a beta Claude API endpoint for Managed Agents sessions) is authenticated on Claude Platform on AWS. It takes the place of the `Authorization: Bearer $ANTHROPIC_API_KEY` header used against `api.anthropic.com`. In curl, two options work together: `--aws-sigv4` gives the signing string, and `--user` supplies the AWS access key ID and secret access key, joined by a colon.

```bash
--aws-sigv4 "aws:amz:$AWS_REGION:aws-external-anthropic" \
--user "$AWS_ACCESS_KEY_ID:$AWS_SECRET_ACCESS_KEY"
```